**How to choose scopes for a Claude Enterprise member lifecycle script**

A script that handles people joining, changing teams and leaving Claude Enterprise can run on one Enterprise Admin API key, since a single key may hold scopes (named permissions) from several APIs. Match each step of the script to a scope as follows.

1. **Check who is already there.** Select `read:members` to list and look up members and invites. The same scope reads roles and their permissions.
2. **Invite, change or remove people.** Select `write:members`. It creates and withdraws invites, changes member roles, removes members and signs members out everywhere, which is in beta.
3. **Maintain groups.** Select `read:rbac_groups` to see groups and who is in them. Add `write:rbac_groups` so the script can create, rename and delete groups and add or remove group members.
4. **Set spending caps.** In the Spend Limits API, `write:spend_limits` sets or clears per-user spend limits and approves or denies increase requests. Pair it with `read:spend_limits` to see the limit that applies to each member and the increase requests that members have made.
5. **Look at Claude Academy enrollments.** If the script reports which new members have enrolled, select `read:academy`. It reads Claude Academy enrollments, and the data includes members' email addresses.

A script that performs all five steps holds these scopes:

```
read:members
write:members
read:rbac_groups
write:rbac_groups
read:spend_limits
write:spend_limits
read:academy
```

Each write scope in this list appears next to its read scope because these write scopes do not cover read endpoints. A script that only reports on members, groups, limits and enrollments can leave out all three write scopes.